**`principal` and `scope` of a user key in List API Keys (Claude API)**

`principal` and `scope` are nested objects on an API key in the example response of List API Keys, `GET /v1/organizations/api_keys`, in the Claude API. For the example key with `key_type` `"user"`, `principal` has type `"user_actor"` and a `user_id`, while `scope` has type `"workspace"` and a `workspace_id`.

```json
"key_type": "user",
"principal": {
  "type": "user_actor",
  "user_id": "user_01WxYzAbCdEfGhJkMnPqRsTu"
},
"scope": {
  "type": "workspace",
  "workspace_id": "wrkspc_01AbCdEfGhJkLmNpQrStUvWx"
}
```